**Q: Top alert tier fires. What does Claude actually do?**

That depends on the metric. The top tier in Stage 6 (Maintain) of the AI-native SDLC playbook is 3σ, meaning a reading more than three standard deviations above the metric's mean, and the playbook gives two examples of it.

When the CI test failure rate breaches 3σ, the monitoring agent quarantines the flaky test or opens a revert PR, and the review gate decides. When the post-deploy 5xx rate breaches 3σ and there was a deployment in the window, the agent triggers the existing rollback pipeline.

At 3σ, Claude may act only by opening a PR into the review gate or by triggering a runbook that was approved in advance.